**How to trust a self-hosted Claude Managed Agents deployment at your authorization server**

These steps are for the administrator of an OAuth authorization server that exchanges workload authorization grants (JWTs signed by a self-hosted Claude Managed Agents deployment) for MCP server access tokens. Keycloak has a dedicated setup that replaces steps 1 to 6.

1. Ask the deployment's operator for the deployment's issuer URL and the key set at its `jwks_uri`.
2. Trust both for grants. If you fetch the key set, keep it for 5 minutes at most. If you paste it, replace it at once with each whole new set, and do the same in any registered client.
3. Issue bearer tokens that are short-lived, and issue no refresh tokens. Each token needs an audience accepted only by the MCP server in `resource`.
4. If you also issue the deployment's single sign-on tokens, get the `audiences` of its `auth.issuers` entry and exclude them from agents' tokens.
5. Serve RFC 8414 or OpenID Connect metadata without a redirect. Include the exact `issuer`, the grant type in `grant_types_supported`, and an `https` `token_endpoint` that has no query. If the token endpoint is on a private address, it must share the host of your issuer URL.
6. If you require a client, register one with `private_key_jwt` under the deployment's key set, using an ID that differs from the deployment's issuer URL. Permit only the JWT bearer grant type, and accept each `jti` once.
7. Send the operator your exact issuer URL, token endpoint, scope names, and any client ID. Tell them whether any service on those ports or on the MCP server's, such as an admin API, trusts the deployment's network.